A sales director launching a renewals program wants to see every sequence of steps that sales currently move through, and then add a separate one for renewals. HubSpot calls each sequence a pipeline and each step a stage. The HubSpot plugin's API reference in Anthropic's claude-tag-plugins repository documents them under the Pipelines API.

Listing returns all pipelines together with their stages, and `{type}` is either `deals` or `tickets`:

```
GET /crm/v3/pipelines/{type}
```

For renewals the director's team uses `deals` and creates the new pipeline with a label, a display order and its stages:

```
POST /crm/v3/pipelines/{type}
{label, displayOrder, stages}
```

The stages of an existing pipeline live under `/crm/v3/pipelines/{type}/{id}/stages`, which accepts `GET` and `POST`, so a step can be read or added there later.